Claire operates Claude Code sessions on her company's own servers, where Claude runs build scripts from many repositories. She saw no reason for those scripts to hold the real credential of the session that launched them, and she had started sketching a wrapper to swap it out before each command.

The self-hosted runner has a flag for this. Claude Code 2.1.353 (December 18, 2026) added `--hide-token-from-sandbox`, which gives commands in the Bash sandbox a stand-in for the session token.

Claire adds `--hide-token-from-sandbox` to the self-hosted runner on her Linux machines and drops the wrapper idea. Two limits shape where it helps. The flag is not available on Windows, so her two Windows runners can't use it. It also concerns commands that run in the Bash sandbox, which are the ones that receive the stand-in.